Suppose an app passes Claude more files as time goes on, or an agent's conversations stretch to more and more turns. In both situations the requests are heading toward the limit of Claude's context window. Developers in that position are the intended audience of the Claude Academy course on giving Claude the right context, which teaches through the Messages API how to fit files and search results inside the window.